The CodSpeed plugin, made by CodSpeed and listed in the Claude marketplace, offers three kinds of performance material to explore, according to its listing. The first is benchmarking results, the second is flamegraphs, and the third is performance comparisons. The listing invites users to "Dive into benchmarking results, flamegraphs, and performance comparisons" through the plugin, which it presents as a performance testing toolkit.